Consultant Amara works for a client that has several workspaces. A teammate suggests reusing a store of saved agent notes from another workspace, and she wants to check which store a deployment uses now and whether the swap is allowed.

In the Anthropic Terraform provider, the `anthropic_beta_deployments` data source lists Claude Managed Agents deployments and the resources attached to their sessions. For a memory store, `items.resources.memory_store.memory_store_id` is a read-only string holding the memory store ID, which has the form `memstore_...`. The store must belong to the caller's organization and workspace.

Amara reads `memory_store_id` on the deployment to identify the current store by its `memstore_` ID. The ownership condition covers both levels, so a store in the same organization but a different workspace doesn't meet it, and she tells her teammate that this store can't be used that way.